A list of companies, people or products, whether held in a CSV file or supplied as inline data, can gain new fields drawn from the web, such as CEO names, funding and contact info. Doing this in bulk, with multi-turn support, is the job of `parallel-data-enrichment`, a skill that comes with the Parallel plugin for Claude.